The Fullstory connector for Claude includes discovery and retrieval tools, whose names begin with discover or get. The discovery tools are `discover_groups` and `discover_org_context`. The retrieval tools are `get_dashboard`, `get_funnel`, `get_funnel_sessions`, `get_journey`, `get_managed_funnels`, `get_metric`, `get_multi_metric_sessions`, `get_opportunities`, `get_opportunity`, `get_opportunity_stats`, `get_pages` and `get_segment`. They are shown in the connector's tool list on the Claude marketplace.